A horror-anthology writing tool leaves authors staring at a halted draft: the streamed scene stopped in a refusal from Claude, and no backup model stepped in. The developer needs to decide what the app does next.

The tool uses client-side fallback, the beta SDK middleware that retries refused requests on listed models. While streaming, the middleware needs a credit token to continue, and some refusals come without one. When a stream ends this way, the developer has two choices.

One is to retry the request without streaming, still through a beta Messages method such as `client.beta.messages.create`, because calls outside the beta namespace pass through the middleware untouched. The author then gets the result in one piece.

The other is to handle the refusal in application code, for example by showing a notice that invites the author to rework the prompt.